Slow-tool remedies for a Claude API agent start in application code: cache the results of lookups that repeat, add timeouts, and move the slow tool off the critical path (the chain of steps the task has to wait on) where the task allows it. Async tools are a further option for a slow custom tool. With them, the application answers the tool call right away, and Claude keeps working while the tool is still running.